**I've checked the role assumptions for our EFS bucket. Now I'd like a record of activity on individual objects too. Is that covered by the same check?**

No, treat it as additional work. With Enterprise Frontier Safeguards (EFS), in beta on Claude Platform, the basic check for an Amazon S3 bucket is to open AWS CloudTrail **Event history** in `us-east-2` and confirm that every `AssumeRole` call into the IAM roles your setup created comes from the Anthropic account in your setup file. For the Claude Console's setup files, that's `804820989669`.

That review tells you who assumed the roles. Logging reads, writes, and deletes of the objects in the bucket is a further step, which Anthropic describes separately under "Anthropic's calls in AWS CloudTrail."